"Is there a cloud where this is already standard?" asks the product lead of a bicycle-shop service assistant. The team wants long repair chats condensed with the last few exchanges preserved exactly, and she would rather skip any opt-in flag.

No platform offers that. Keep-tail compaction, which summarizes older turns and sends recent ones word for word after the summary, is in beta everywhere it appears: the Claude API, Amazon Bedrock, Amazon Bedrock (bedrock-runtime), Claude Platform on AWS, Claude Models on Google Cloud (Google managed) and Microsoft Foundry. It also works on select models only, with lists that vary by platform. Beta headers are how Claude Platform gives access to experimental features and new model capabilities before they become part of the standard API. The one required here is `compact-2026-09-04`; on bedrock-runtime it travels in the InvokeModel request body.